An insurance-quote startup is deciding whether to upgrade its policy comparison feature. Its analyst plans a head-to-head test with both Claude Sonnet 4.6 and Claude Sonnet 5 set to `high`, assuming that the same label means the same amount of work.

Effort names do not line up across these versions. The effort parameter tunes intelligence against token spend, and the rough cross-model mapping is shifted: Claude Sonnet 5 at `high` is comparable to Claude Sonnet 4.6 at `max`, and Claude Sonnet 5 at `medium` is comparable in intelligence to Claude Sonnet 4.6 at `high`. A `high` versus `high` run therefore compares unlike settings.

When benchmarking, the analyst should match settings by observed thinking length, not by effort name. That means running each model at several levels, noting how long the thinking is, and pairing the levels whose thinking lengths are similar.